**Q: If someone picks Continue with Claude on my connector, can I create their account right away and show our terms afterward?**

No, the order is fixed. Under Section 2 of Anthropic's Linked Identity Terms, a developer who offers signing in with Claude (beta) must present both a privacy policy and terms to the person before creating an account for them. The place for them is your sign-up steps, which a new user sees after Claude's approval page and before your permission screen.

Section 2 covers deletion as well. It says when you must delete Sign-In Data, such as the person's name and email address. You can read the Linked Identity Terms at https://www.anthropic.com/legal/linked-identity-terms.